The size test comes first in an Inference hooks file check (beta, Claude Enterprise), ahead of reading sensitivity labels. When a claude.ai upload exceeds the organization's size limit, Anthropic sends no file frame (the request to the AI security server) and refuses the file by default. Three situations change that: shadow mode, being outside the rollout percentage, and **Allow with no check**. In those, the oversized file is neither checked nor refused.